**`logLevel` plus the logger's own level**

`logLevel: "debug"` on an Anthropic TypeScript SDK client sends all messages to a custom logger, but the logger's own level can still hide some of them. Pino shows why this matters: its default level is `"info"`, which hides debug messages. Both levels need to be `"debug"`.

```typescript
import pino from "pino";

const client = new Anthropic({
  logger: pino({ level: "debug" }).child({ name: "Anthropic" }),
  logLevel: "debug"
});
```

Even with this setup, pino prints only the message text, so headers and bodies don't appear.